A background worker drafts sponsor thank-you letters for a charity fun run. Its rule is simple: whenever the Claude API answers HTTP 429, the letter goes back in the queue. One week the queue empties as usual. Another week the same letters circle all day and none is written.

Status 429 `rate_limit_error` has two causes that need opposite handling. When too many requests triggered it, a retry is appropriate. When a monthly spend cap triggered it, the error is not retryable, and requeuing the letters achieves nothing.

The worker therefore cannot base its decision on the number 429 alone. The developer logs each failure's explanation, which the error body holds in `error.message`, establishes which cause applies, and requeues only the failures caused by request volume. Spend-cap failures leave the queue and are reported to a person.